Mei is a front-end developer writing her first piece of server-side code on Netlify. She has found examples online that look different from one another and wants to know which shape of handler she should be writing now.

The Netlify Skills plugin for Claude Code covers this detail. Its marketplace listing gives the modern Netlify function syntax as:

```
export default async (req, context)
```

The function is an async function, it is the file's default export, and it takes two parameters named `req` and `context`. The plugin emphasizes current Netlify conventions, including v2 functions, and this syntax is one of the practical details its skills cover. With Netlify Skills installed, Mei can ask Claude, "Create a serverless function that handles POST requests at /api/submit," and Claude draws on the relevant skill.